Hoping to serve each analyst different settings, a developer at a hedge fund puts a double-brace placeholder into the address that the Claude Office add-in calls at startup. The placeholder is never filled in.

This is expected, according to the bootstrap guide in Anthropic's claude-for-msft-365-install plugin. A `{{key}}` template is a placeholder that the add-in replaces with a config value, and it expands in one place only: the `url` and `headers` values of an `mcp_servers` entry. Every other value is used exactly as written. That includes `bootstrap_url`, the address of the admin-hosted endpoint that returns per-user JSON, so a `{{...}}` there stays literal.

He should keep `bootstrap_url` a fixed address and tell users apart by the Entra token that his endpoint validates. The request carries that token when the manifest sets `entra_sso=1`:

```
Authorization: Bearer <entra_token>            # only if entra_sso=1 in manifest
```